An offer letter might omit an at-will employment clause or a legal review disclaimer. An interview guide might have no interview stage map or debrief guide, and a job post might skip an opening hook or an account of what success looks like in year one. These gaps appear in the sample questions for Phases 5, 4 and 3 respectively, where Claude asks whether to add them to a user's existing document. The samples come from the job-post-builder skill in Anthropic's Small Business plugin.